**Q: I've used the refusal fallback features in the Anthropic Python SDK since 0.108.0. I noticed the string `fallback-refusal-middleware` on my requests. Where did it come from, and did anything else change later?**

That string is a tag the SDK adds. Starting with version 0.111.0 (2026-06-18), the Anthropic Python SDK tagged requests made through its refusal-fallback middleware with `fallback-refusal-middleware`. That middleware is the client-side fallback option, introduced in 0.108.0 for API providers that do not support server-side fallbacks. Two further changes arrived in version 0.120.0 on 2026-07-24: the client-side fallback credit token types were expanded, and a default option for server-side fallbacks was added.